A boat-charter booking service completes marina berth applications, which arrive as PDFs. The developer has written Python utilities for the job but describes them to Claude only loosely, as "analyze it, then fill it in." In an Agent Skill with code (a `SKILL.md` file bundled with scripts), each workflow step can state the exact command:

```markdown
**Step 1: Analyze the form**
Run: `python scripts/analyze_form.py input.pdf`

**Step 2: Create field mapping**
Edit `fields.json` to add values for each field.

**Step 3: Validate mapping**
Run: `python scripts/validate_fields.py fields.json`
Fix any validation errors before continuing.

**Step 4: Fill the form**
Run: `python scripts/fill_form.py input.pdf fields.json output.pdf`

**Step 5: Verify output**
Run: `python scripts/verify_output.py output.pdf`
If verification fails, return to Step 2.
```

The first script extracts the form fields and their locations and saves them to `fields.json`. Checks come both before and after filling, and a failed verification sends the workflow back to the field mapping in Step 2.